**Who issues the tool calls? Scripts and concurrency in Claude Managed Agents async tools**

Async tools are a Claude Managed Agents setting, fixed when a session is created with `async_tools={"type": "enabled"}`, that lets the agent keep working while its tool calls run. They differ from the Messages API feature of the same name. In Managed Agents the server tells the model that a call is still running, and each call gets at most one result.

In such a session the agent writes scripts that call its tools, and Anthropic's servers execute those scripts. The client never sees a script, because no event shows one. It does see the calls: every call that runs produces the events it usually produces, such as `agent.custom_tool_use` for a custom tool, which is a tool that your own code runs.

Three properties shape the client.

*Calls overlap.* Two calls can be in progress at the same moment. If a `reserve_room` tool and a `cancel_room` tool both edit one in-memory calendar, the client must protect that calendar, for example with a lock.

*Status says little about pending calls.* The session reports `running` while any other work can continue. A call that waits on the client might therefore never be followed by `session.status_idle`. The tool-use event on the stream is the cue to act, and the client handles it on arrival.

*Answers have no fixed sequence.* The client can reply while the status is still `running`, and in whatever order suits it. If `cancel_room` arrives second but finishes first, its result can go out first, with `custom_tool_use_id` identifying the call that it belongs to.